**Q: I had my computer hooked up to a Claude Code cloud session for a build, then disconnected it. I figured I could share the session with a teammate now, but I can't. And another browser made me sign in again. What's going on?**

Both are lasting effects of having connected your computer. From that point, the cloud session can't be shared, and it opens only on trusted devices. A browser or Desktop app that isn't trusted yet can therefore ask you to sign in again.

Disconnecting doesn't lift either limit, since both stay on that session afterward. If you plan to share a session with teammates, don't connect a computer to that one.